The `stop_details` field of a Claude Managed Agents `session.status_idle` event gives evidence in only one direction. When its `type` is `"refusal"`, a safety classifier refused the turn. When the whole field is `null`, nothing is settled: every turn that wasn't refused has `null` there, and a refused turn can have it too. The handler must then look at `stop_reason.type` on the same event and treat `"refusal"` as a refused turn. Managed Agents offers streaming refusals in beta on the Claude API and Claude Platform on AWS.